Get Compliance Group, the Claude API endpoint that returns one group by ID, can be called from a shell with curl. The command puts the group's ID from `$GROUP_ID` into the URL, sets `anthropic-version` to `2026-10-21`, and passes the key stored in `$ANTHROPIC_COMPLIANCE_API_KEY` as a Bearer token in the `Authorization` header.

```bash
curl https://api.anthropic.com/v1/compliance/groups/$GROUP_ID \
    -H 'anthropic-version: 2026-10-21' \
    -H "Authorization: Bearer $ANTHROPIC_COMPLIANCE_API_KEY"
```